**Q: Same model, same prompt, same tasks, different score. Did I break my eval harness?**

Not necessarily, because small evaluation sets vary between identical runs. Anthropic saw this on tau2-bench retail (September 6, 2026): three identical runs of Claude Sonnet 5 at default effort on the 57 held-out tasks ranged from 42 to 47 passes, a 5-task spread with nothing changed.

A swing that size can make a candidate look better than it is. In that same search, driven by the Claude API skill's `hillclimb` configuration-search command, a prompt edit aimed at accuracy scored 79.8% on two runs. Three fresh runs put it at 73.7%, below the 79.5% starting point, and the edit was reverted.